**On the claude-desktop-buddy, when Claude asks for permission, the front button approves and the right-hand one denies. Do I have that right?**

Yes. During an approval prompt on the claude-desktop-buddy device, button A (front) approves and button B (right) denies.

Outside an approval prompt the same buttons navigate. Button A goes to the next screen from the Normal, Pet and Info screens. Button B scrolls the transcript on the Normal screen and turns to the next page on the Pet and Info screens. Holding A opens the menu from all of these, including while an approval prompt is showing.